**Q: I assumed a Claude project only handles work I send by hand, and that anything on a schedule has to be set up somewhere else. Is that right?**

No. Claude can create scheduled tasks from a project, the ongoing conversation in which it coordinates related work as parallel threads. The tasks it creates there fall under Claude Code's scheduled tasks feature, which automates work and covers schedules, triggers, and management. When you want to understand how a project-created task is scheduled, what triggers it, or how to manage it, scheduled tasks is the feature to look at.

Projects are in public beta on Pro, Max, Ultra, Team, and Enterprise plans.